**I'm tired of typing a flag every time. How do I make all Claude Code terminal sessions on my laptop ask before acting?**

Set `permissions.defaultMode` in your user settings file, `~/.claude/settings.json`. That key chooses the starting permission mode for every terminal session you start on the machine. Manual mode, the one that asks before most edits, shell commands, and network access, has the config value `default`:

```json
{
  "permissions": {
    "defaultMode": "default"
  }
}
```

To confirm it worked, start a new session and look for `⏸ manual mode on` in the status bar. For terminal sessions, a default set in a project's `.claude/settings.json` or in managed settings takes precedence over this file, and a `--permission-mode` flag overrides it for a single session.